**Q: I assumed that when Anthropic does usage research with Clio, employees are basically reading people's chats. Isn't that how it works?**

No. When Clio, Anthropic's privacy-preserving analysis system, is used for research or to analyze product usage in aggregate, it gives Anthropic employees no access to raw user conversations. It gives them no access to customer-specific data either. What comes out of those runs is anonymized, aggregated information about general patterns and trends.

There is a separate case to keep apart from this one. Anthropic uses a different version of Clio to improve its safety systems, and the results of those safety-focused runs can be linked back to individual accounts. Only a small number of authorized staff can view them, under strict access controls.